A consultant asks Claude Code for a breakdown of her usage and is surprised that no browser window appears. She gets a file path instead, and she wonders who built the sortable tables she finds once she opens the file herself.

Both points follow from the session-report skill in Anthropic's anthropics/claude-plugins-official repository. The bundled HTML template supplies the interactivity: sorting, expand/collapse and block-character bars. Claude's job is data and narrative, not markup. The skill asks for terse, specific commentary that references actual project names, numbers and timestamps from the analyzer's JSON.

In the final step, Claude reports the saved file path to the user. The skill tells it not to open or render the file, so viewing the report is left to the consultant.